**How Claude Sonnet 5 decides how much to write**

Claude Sonnet 5 calibrates response length to task complexity instead of applying one standard level of verbosity. In practice, a simple lookup usually earns a shorter reply, and open-ended analysis a longer one. Products that depend on a particular style or length might need prompt tuning. To push output toward brevity, a prompt can include:

```text
Provide concise, focused responses. Skip non-essential context, and keep examples minimal.
```